Who puts the authentication on a request when Claude calls a billing service from a Slack support channel? Claude Tag does. Claude only runs the command, such as an HTTPS `curl` to `billing.example.com`, and Claude Tag permits it and adds one of two things: the secret itself, or an access token fetched using that secret. The secret is withheld from Claude, although Claude will see it if the service echoes it in a reply, since Claude reads those replies. The stored secret behind this arrangement is a Claude Tag Bundle credential, which Claude Enterprise organizations can manage through the beta Claude Tag API.